**Where a Tier 1 SDK revision support rule belongs in MCP**

How long must a Tier 1 SDK support one revision of the Model Context Protocol specification? That differs from asking how long a single feature inside a revision survives, and the two questions have different homes. Support for whole revisions was assigned to an amendment of SEP-1730, the SDK tiering system. The proposal that made this assignment is SEP-2596 (Specification Feature Lifecycle and Deprecation Policy, created 2026-04-17), which covers feature lifetimes only. It fixed no revision support period of its own and called for work on the amendment to proceed in parallel.